**Q: New to Claude Code here. Can I control how long it waits for a streaming reply to even begin arriving?**

Yes, with the environment variable `CLAUDE_STREAM_FIRST_BYTE_TIMEOUT_MS`. It sets the first-byte deadline: the time, in milliseconds, allowed for the first response byte of a streaming request to arrive.

Two caveats apply. First, the variable matters only on connections where the first-byte deadline runs. On Amazon Bedrock streaming requests, for example, setting `CLAUDE_ENABLE_BYTE_WATCHDOG_BEDROCK=1` enables the deadline, while `CLAUDE_ENABLE_BYTE_WATCHDOG=0` turns it off where it would otherwise run. Second, Claude Code clamps and extends the number you give it, so the deadline in effect may differ from the value you typed.

It is a different setting from `CLAUDE_STREAM_IDLE_TIMEOUT_MS`, which governs the idle watchdogs that close a stalled connection.